To keep a User's membership in an Anthropic RBAC Group as code, a Terraform configuration has to state two things: which group and which User. Both values are Strings and both are required. The group's ID goes in `rbac_group_id`, and the User's ID goes in `user_id`. The resource that takes these two arguments is `anthropic_rbac_group_member`, part of the public beta Anthropic Terraform provider published as `anthropics/anthropic`.